**Q: How does someone who uses both Claude Code and Claude Cowork keep their context and writing voice consistent across the two?**

Sejal Parikh, Staff Product Manager at HubSpot, described a two-part approach in Anthropic's Q&A with HubSpot leaders. For voice, Parikh uses a writing style guide skill, a reusable setup that keeps every draft sounding like Parikh's own writing. For context, Parikh stores everything in an Obsidian vault. "My context lives in my Obsidian vault, so I move between Claude Code and Cowork without losing anything," Parikh said. Both points were part of Parikh's advice for teams that are thinking about getting started with Claude Cowork.